**Q: My Claude Code plugin works on my laptop with absolute paths to its scripts. That fits the plugin-dev guidance as long as the paths are correct, right?**

No. The plugin-dev toolkit's portability best practices call for relative paths only, so absolute paths go against the guidance even when they resolve on your machine. The plugin-dev README lists three portability practices that all of its skills emphasize:

- Use `${CLAUDE_PLUGIN_ROOT}` everywhere.
- Use relative paths only.
- Use environment variable substitution.

`${CLAUDE_PLUGIN_ROOT}` is the variable that plugin-dev recommends for portable paths. The hook-development skill covers it, and the variable name is itself one of that skill's trigger phrases.